Each rerun of a bookstore chain's CI job starts from the top, so a stalled check on the shelf-talker plugin leads to another copy of the same build being sent. The job throws away the upload's identifier when it exits.

A Plugins API release pipeline should keep the ID of a new build's version. When the content scan blocks that version or is still `processing`, a later run skips the upload and starts at the step **Check the new version's scan** with the kept ID.

The plugin is pinned at this stage, so members keep the served version while the build waits. If the developer needs to upload anything, it goes in as the next build, and the blocked build does not prevent later ones. After a later build is promoted, the job stops checking the blocked one.